**Q: Which request settings does Claude Fable 5.2 refuse outright? My logged requests come from an older model, and I want to measure thinking breaks on the new one.**

Claude Fable 5.2 rejects these shapes before the preserved-thinking check (which matches replayed `thinking` blocks against the earlier conversation) even runs:

- `thinking.type` set to `enabled` or `disabled`
- a forced `tool_choice` of `any` or `tool`
- an assistant prefill as the last message
- non-default `temperature`, `top_p` or `top_k`

Find them in your captured requests and convert them before measuring. Watch prefills in particular: the drop-block probe, the script that replays captures to count dropped thinking, leaves a prefill unchanged, and the resulting 400 appears in its "not evaluated" line.